An e-learning company that generates quizzes with the Claude API keeps its migration decisions in chat threads. This morning someone decided which model tiers are affordable enough to test, and the reasoning is already scrolling out of sight.

In an eval-driven Claude cost-reduction search, that decision is the cost-plausibility screen: it projects each tier's low-effort cost and determines whether the tier stays in the model × effort grid or moves to the above-grid extension. The screen's verdict and its basis are recorded in the pre-registration, the plan fixed before round 1 that also holds the quality floor and its rationale.

For the quiz team, the entry says which tiers stayed in, which moved out, and what the verdict rested on, such as the effort-matched projections and any token-economy evidence. Exclusion errors are silent, since an excluded tier is not tested in the grid.